An interrupted stream, in the Claude Messages API, is a streamed reply that breaks off before it is complete. This happens occasionally, for example when the connection drops or when the API sends an error event during periods of high usage. Planning for it takes two steps in any language: save the text as it arrives, and catch the errors that an interruption raises. With the text saved, the app can leave it on screen and ask Claude to finish the reply.